**A Python loop for resuming long Agent Skills jobs**

*I've built plenty of API clients. What's the standard pattern for driving a paused Skill operation forward on the Claude Messages API?*

Use a bounded loop around the `pause_turn` stop reason, which signals a paused long-running operation. Starting from your first `response` and its `messages`, break on any other stop reason. Otherwise append the response content unchanged and call again with the container ID, the Skills and the code execution tool:

```python
max_retries = 10

for _ in range(max_retries):
    if response.stop_reason != "pause_turn":
        break

    messages.append({"role": "assistant", "content": response.content})
    response = client.messages.create(
        model="claude-opus-5-6",
        max_tokens=4096,
        container={
            "id": response.container.id,
            "skills": [
                {
                    "type": "custom",
                    "skill_id": "skill_01AbCdEfGhIjKlMnOpQrStUv",
                    "version": "latest",
                }
            ],
        },
        messages=messages,
        tools=[{"type": "code_execution_20250825", "name": "code_execution"}],
    )
```

The cap of 10 is an example value.